**One Claude API request wrote 30,000 tokens to the prompt cache, read 100,000 from it and had 400 fresh tokens. How much input quota did it use?**

It used 30,400 tokens. The Claude API's default input tokens per minute (ITPM) limit is cache-aware and adds up two fields only:

```text
input_tokens + cache_creation_input_tokens = 400 + 30,000 = 30,400
```

`input_tokens` holds the tokens after the last cache breakpoint, and `cache_creation_input_tokens` holds the tokens being written to the cache. Both count. The 100,000 tokens in `cache_read_input_tokens` were read from the cache and are left out. Filling the cache therefore spends ITPM capacity, and reading it later doesn't.